A platform team hands its engineers Claude Code with credentials already supplied through `apiKeyHelper`. New hires still try to sign in from the session, get confused, and ask Yusuf in the support channel which account to use.

When authentication is handled externally, through API keys or `apiKeyHelper`, the sign-in command can be taken out of view. Setting `DISABLE_LOGIN_COMMAND` to `1` hides `/login`. A separate variable, `DISABLE_LOGOUT_COMMAND`, hides `/logout` when set to `1`. Each variable hides one command, so Yusuf sets both under the `env` key of a `settings.json` file:

```json
{
  "env": {
    "DISABLE_LOGIN_COMMAND": "1",
    "DISABLE_LOGOUT_COMMAND": "1"
  }
}
```

Claude Code reads these values directly from the file, so they apply no matter how `claude` was launched.